The monthly report is due, and Devon, an analyst at a travel publisher, cannot make the figures agree. In Search Console's generative AI reporting, the total on the chart differs from the sum of the page rows, and the country and device breakdowns give other totals again.

The skill for this case is `aio-aggregation-reconciliation`, one of the Agent Skills in the Automations.app AEO & AI Overview Optimizer plugin. It reconciles mismatched Search Console generative AI chart, page, country, device and date totals. Its method is to make four kinds of scope explicit: canonical, aggregation, row-limit and date scope. With those stated, Devon can see on what basis each total is being compared. Because the plugin's listing describes it as written guidance only, with no built-in network client, Devon brings the conflicting totals to the conversation himself.